A driver instance for the beta browser or computer toolset is itself a valid entry in `tools` when you call the tool runner in Anthropic's SDKs. The driver operates the browser or desktop, and the tool runner runs the agentic loop. If `browser` holds the instance, the Python keyword argument to `client.beta.messages.tool_runner` is:

```python
tools=[browser],
```

The TypeScript property passed to `client.beta.messages.toolRunner` is:

```typescript
tools: [browser],
```